What happens if a weakness turns up in a Claude product's enforced restrictions and a quick repair isn't possible? The builder shouldn't go on handling the product as non-promptable, the class of offerings whose limits the product enforces. Instead, the offering is to be regarded as promptable, with the requirements of that class applying to it. This rule belongs to the guardrail called "fix gaps in the limit."